tres-report-analyzer, a skill in the TRES Finance plugin for Claude Code, extracts data from an uploaded XLSX report with the Python script at `scripts/analyze_report.py`. It is run like this:

```bash
python /path/to/skill/scripts/analyze_report.py "/path/to/uploaded/file.xlsx" --output /path/to/output.json
```

The script's output is a JSON file of extracted metrics. Should the script fail, or should it not yet support the report type, the skill tells Claude to read the file directly with openpyxl and perform the analysis inline.